**Errata for our internal wiki page on Claude Models on Google Cloud (Anthropic managed)**

A review found five incorrect statements. The corrections below replace them.

**1. "Expect smaller context windows than on the Claude API."**
Correction: context window sizes match the Claude API, model for model.

**2. "Claude spend is outside our Google Cloud commitment."**
Correction: billing goes through Google Cloud Marketplace, and usage counts toward a Google Cloud spend commitment as other Marketplace purchases do.

**3. "To cap a team, give it a workspace with a spend limit."**
Correction: a workspace limit by itself doesn't contain the team. IAM roles granted on the Google Cloud project let the team use every workspace in that project. Give the team a project of its own and set a spend limit on that project's Anthropic organization.

**4. "In the Request higher limits form, enter the day's tokens, summed across models."**
Correction: in this Claude Console form, **Input** and **Output** under **Peak tokens per minute** are peaks per minute. Each model chosen in **Which models?** gets the same numbers, so don't add models together. Leave tokens read from the cache out of **Input**, because most models don't count them toward input-token limits (cache-aware ITPM). A peak minute with 900,000 input tokens, 600,000 of them read from the cache, is entered as 300,000.

**5. "Every organization can use that form."**
Correction: it is closed to organizations with HIPAA readiness enabled, a zero data retention (ZDR) arrangement, or customer-managed encryption keys (CMEK) turned on. They see **Contact sales** or get an error on sending, and they contact their Anthropic account representative or sales at https://claude.com/contact-sales. Other organizations may use those contacts too.